Connector file transfers in Claude include a confirmation step. When a user has Claude send files to a connected app, Claude asks the user before it sends the first file to that app. The check applies to each app, so a user who sends files to two different connected apps is asked ahead of the first file going to each one of them.